Immediate test feedback after a code change is the aim of the test runner hooks that the claude-automation-recommender skill, in the claude-code-setup plugin, suggests for Claude Code. Both are PostToolUse hooks. A Python project showing `tests/` or `test_*.py`, plus `pytest.ini` or pytest in `pyproject.toml`, is matched to a hook that runs pytest on the changed files. A JavaScript/TypeScript project showing `*.spec.ts`, `*.test.ts` or `__tests__/`, plus `jest` in package.json or `jest.config.js`, is matched to a hook that runs the related Jest tests.